Every time Claude turns down a request in a podcast show-notes generator, the developer's code resends it with a reworded prompt and assumes that the retry counts for whatever credit the refusal carried. On Claude Platform, the mechanism in question is fallback credit, and two conditions decide whether that assumption holds.

First, fallback credit is tied to a credit token, and a refusal has a credit token only in certain cases, so the code needs to check for one instead of expecting it on every refusal. Second, a retry that redeems fallback credit must match certain conditions, so a freely rewritten request cannot be assumed to qualify. The Fallback credit redemption reference states when a refusal has a credit token and what a retry must match. The developer compares the show-notes retry against those requirements before relying on it.